Last month the owner of a small accounting practice said no to an integration that her staff wanted in Claude. She has changed her mind, but her attempt to approve the old ask fails.

What she hit is `connector_request_denied`, an HTTP 400 error in the Claude platform's beta Connector Requests API. Its details type, `BetaConnectorRequestDeniedErrorDetails`, holds:

```
error_code: "connector_request_denied"
```

The error means that the Connector Request, the organization's record of members asking for a directory connector, was denied and no member is waiting on it, so it cannot be approved. She has two ways forward. One is to enable the connector in claude.ai's settings. The other is to remove any Connector Request Block, the setting that stops members from asking, and then approve after a member asks again with `POST /v1/organizations/connector_requests/{directory_connector_id}/approve`.